**`seen.clear()`, `calls.clear()`, `states.clear()` at each connection (Managed Agents, Python)**

These three resets wipe the handled event IDs, the known tool calls and the per-call states every time the Claude Managed Agents reference tool loop connects. The loop then replays the session's entire history, so its picture never depends on what a previous stream delivered. One check comes before the reset: a session whose status is `"terminated"` ends the loop. `sessions` is the SDK's async beta namespace, on Python 3.11+ with `anthropic` 2.19.0+.

```python
if (await sessions.retrieve(session.id)).status == "terminated":
    break
seen.clear()
calls.clear()
states.clear()
done = False
async for event in sessions.events.list(session.id):
    track(event)
```